**Q: I've got a credential vault defined with Anthropic's Terraform provider and only set its name so far. As I understand it, there are just three other settings I can add. Is that right?**

Yes, that count is correct. Besides the required `display_name`, the `anthropic_beta_vault` resource accepts three optional arguments:

- `betas` (List of String) holds extra values to send in the `anthropic-beta` header.
- `deletion_protection` (Boolean) decides whether Terraform refuses to destroy or replace the vault, and it defaults to `true`.
- `metadata` (Map of String) attaches arbitrary key-value pairs to the vault.

The remaining fields in the schema, such as `id` and `created_at`, are read-only attributes rather than arguments. The provider, `anthropics/anthropic`, is in public beta, so breaking changes are possible.